**Decision guide: do it yourself, contact support, or use a workaround**

Billing requests on a web-purchased Claude Pro, Max, or Ultra subscription have different routes, and one has no route at all.

**You want to delete a saved card that is listed in Settings > Billing.** Handle this yourself: open the card's three-dot menu (More actions) and pick "Remove". If the card is your default payment method, make a different card the default beforehand. If the subscription or an unpaid invoice still relies on the card, it cannot be removed yet.

**You want to delete the only card on your account.** Contact Anthropic's support team.

**You want to delete an old card that is missing from the list.** This also goes to the support team. Some cards used in the past do not appear in Settings > Billing but can still be stored with Anthropic's payment processor.

**You want to be charged on a different day.** No direct way of moving the billing date exists, but there is a workaround. Unsubscribe from your current plan, then resubscribe on the date you prefer, which establishes a new monthly billing cycle from that date. Spend any unused limit resets before the plan ends, because their availability after you resubscribe is not guaranteed.

**You want to correct an invoice that is already paid.** Neither you nor Anthropic can do this. Information on a finalized, paid invoice cannot be edited, and Anthropic's internal teams are unable to reissue a paid invoice or alter previous ones.